**API providers for Claude Code**

An API provider is the service through which Claude Code connects to Claude. Five are available to organizations: Claude for Teams / Enterprise, Claude Console, Amazon Bedrock, Google Cloud's Agent Platform, and Microsoft Foundry. Picking one has four consequences. It affects how usage is billed, how developers authenticate, which compliance posture the organization inherits, and which Claude Code features its developers are able to use.